A zoo's visitor app, backed by C#, should give Claude the forecast and then nudge it to mention indoor exhibits. The developer is unsure how to package the lookup's answer and where the nudge belongs.

The C# SDK tool runner (beta) lets you supply a turn yourself through `runner.PushMessages(...)`, which makes the runner skip its own append and tool execution. Build a `BetaToolResultBlockParam` from the tool call's ID, send it inside a user message, and place the follow-up after it. The assistant turn comes first:

```csharp
var toolResult = new BetaToolResultBlockParam(toolUseBlock.ID)
{
    Content = await getWeatherTool.ExecuteAsync(toolUseBlock, default),
};

runner.PushMessages(
    assistantTurn,
    new BetaUserMessageParam { Content = new List<BetaContentBlockParam> { toolResult } },
    new BetaUserMessageParam { Content = "Mention indoor exhibits." }
);
```

`toolUseBlock` is the tool call from the response, and `assistantTurn` is a `BetaAssistantMessageParam` holding that response's content. Do this only when the stop reason is `tool_use`.